Dozens of patients with heart failure were found, in an initial wave of review, to have opportunities for evidence-based improvement in how their medications were managed. The next step belonged to cardiologists, who could validate each case and notify care teams. Anthropic's customer story reports this outcome from the University of Texas Medical Branch (UTMB), where the screening was done by Qualified Health's platform built with Claude Sonnet 4.5.